During a design review of a Model Context Protocol (MCP) gateway, a security architect asks whether the protocol has any plans around proving possession, and who is driving them. Her colleague has heard an acronym but can't say how far along it is.

The acronym is DPoP, short for Demonstrating Proof of Possession. In the MCP roadmap last updated 2026-11-16, it is a listed deliverable of the Agent Identity Working Group, a group that is itself forming during this roadmap period. The group has two aims: finalize the DPoP specification, then concentrate on widespread adoption.

For the review notes, the accurate wording is "planned." The roadmap reflects current thinking, not a firm commitment, and items may be delivered differently or deferred. The architect can find DPoP under priority area 3, "Agent Identity and Enterprise-Ready Security."